An operations manager keeps the firm's BlackRock Advisor Center library tidy, and before advisors start running portfolio reviews with Claude she wants to know what new items could show up in it.

The portfolio-rebalance-review skill in Anthropic's Claude for Financial Advisors plugin makes only two writes. The first is the saved portfolio that Step 2b builds for the analytics to read. The second is the proposed book that Step 4b saves when the advisor asks for the current-against-proposed comparison. Each follows its own step's rules, and neither is saved without the advisor's agreement.

Saving a standalone portfolio is out of scope, as is every proposal or model write. The skill tells Claude never to offer to build a proposal, save a model, or change anything an advisor would deliver to a client.